**Describing a Ruby tool's structured result**

A Ruby developer whose Model Context Protocol (MCP) tool returns JSON data for applications needs a way to say which fields that data holds. With the Ruby MCP SDK (1.6.0 or higher, on Ruby 3.4 or higher), the fields go under `properties:` and the mandatory ones under `required:`, in JSON Schema style, just as arguments are written for `input_schema(...)`. This is written at class level inside the `MCP::Tool` subclass, and the declaration that holds it is `output_schema(...)`.

```ruby
class GetForecast < MCP::Tool
  tool_name "get_forecast"
  output_schema(
    type: "object",
    properties: {
      latitude: { type: "number" },
      longitude: { type: "number" }
    },
    required: ["latitude", "longitude"]
  )
end
```